**C#: what follows a failed retry of a refused Claude request**

On non-streaming calls in C#, one failing fallback entry doesn't end the chain: the following entry runs, and the error that's raised is the last entry's. A 400 adds a step when the retry carried a credit token and its entry set more than `model`. In that case the retry goes out once more, tokenless, first. This is how the beta `BetaRefusalFallbackHandler` behaves, and a `using` block supplies its state:

```csharp
var fallbackState = BetaFallbackState.Create();
using (fallbackState.Use()) { /* request */ }
```